**Q: I'm building the loop that reminds a silent Claude agent to report progress. I assumed the thinking display beta was the only one to pass. Is that what the request should look like?**

Anthropic's Python example for the Claude API passes two betas, not one: `thinking-display-updates-2026-08-18` and `mid-conversation-system-clear-at-2026-08-21`. The loop uses both progress updates (`thinking` blocks with text under `display: "updates"`) and turn-scoped system messages (instructions that last until the next user message). Each step makes this call on the beta client, where `tools` holds your tool definitions and `messages` holds the conversation:

```python
response = client.beta.messages.create(
    model="claude-opus-5-6",
    max_tokens=16000,
    betas=[
        "thinking-display-updates-2026-08-18",
        "mid-conversation-system-clear-at-2026-08-21",
    ],
    tools=tools,
    messages=messages,
    thinking={"type": "adaptive", "display": "updates"},
)
```